After generating a key in the AWS Console for Claude Platform on AWS, you have two ways to hand it to an SDK client and skip SigV4 signing. One is at client creation: Rust takes `Auth::ApiKey`, C# `AwsClientOptions.ApiKey`, Java `.apiKey()`, Go `APIKey`, TypeScript and PHP `apiKey`, and Python `api_key`. The other keeps the key out of the constructor call by placing it in the environment variable `ANTHROPIC_AWS_API_KEY`:

```bash
export ANTHROPIC_AWS_API_KEY='YOUR_KEY'
```